# Code review: the `get_alerts` handler

Under review is the alerts tool of a Model Context Protocol (MCP) weather server that uses the TypeScript MCP SDK, version 2.0.0 or higher. `makeNWSRequest` is its helper for calling the National Weather Service (NWS) API at `NWS_API_BASE`.

```typescript
// in the tool config
inputSchema: z.object({
  state: z.string().length(2).describe("Two-letter US state code (e.g. CA, NY)"),
}),

// in the handler
const stateCode = state.toUpperCase();
const alertsUrl = `${NWS_API_BASE}/alerts/active/area/${stateCode}`;
const alertsData = await makeNWSRequest<AlertsResponse>(alertsUrl);

if (!alertsData) {
  throw new Error(`Unable to fetch alerts for ${stateCode}.`);
}

const alerts: Alert[] = (alertsData.features ?? []).map((feature) => ({
  event: feature.properties.event ?? "Unknown",
  area: feature.properties.areaDesc ?? "Unknown",
  severity: feature.properties.severity ?? "Unknown",
  description: feature.properties.description ?? "No description available",
  instructions:
    feature.properties.instruction ?? "No specific instructions provided",
}));

// helper
function formatAlert(alert: Alert): string {
  return [
    `Event: ${alert.event}`,
    `Area: ${alert.area}`,
    `Severity: ${alert.severity}`,
    `Description: ${alert.description}`,
    `Instructions: ${alert.instructions}`,
  ].join("\n");
}
```

**Input.** The zod object in `inputSchema` both restricts `state` to two characters and describes it. The handler then uppercases the value before it builds the URL.

**Failure and quiet weather.** An `Error` is thrown only if the request yields no data. When a state has nothing active, the result is an empty list, which agrees with the tool's output schema: an object whose `alerts` array may be empty.

**Fallbacks.** Keep the `??` operators. All five alert fields in the output schema (`event`, `area`, `severity`, `description`, `instructions`) are strings, while NWS delivers nulls for these fields instead of dropping the keys. A default for absent keys would let those nulls through.

**Text.** `formatAlert` turns the structured alert into labeled, newline-separated lines for the model, as `formatPeriod` does for forecast periods.